# A Conversation About a Claude Enterprise Admin Script

*Priya maintains scripts for a Claude Enterprise (claude.ai) organization. Tom has just taken over two of them.*

**Tom:** The group sync script sends `anthropic-beta: ce-user-management-2026-07-13`. Is that still needed?

**Priya:** No. The Admin API user-management endpoints for Claude Enterprise, which handle members, invites, groups, and custom roles, left beta on August 19, 2026. Group and custom-role requests stopped requiring that header, and requests that still sent it were accepted unchanged.

**Tom:** Then I could port the script from curl to the Python SDK. The Admin API arrived there under `client.beta.organization` on August 26, 2026.

**Priya:** That release left out what you need. It added things like workspaces, API keys, rate limits, and service accounts to the `ant` CLI and seven SDKs. The Claude Enterprise user-management and analytics endpoints remained curl-only, and so did usage and cost reports.

**Tom:** The other script counts sessions by product. It calls this Compliance API endpoint:

```
GET /v1/compliance/apps/sessions/local
```

It logs `product_surface` values that it doesn't recognize.

**Priya:** The local session endpoints cover sessions on users' machines, and they gained two products on August 26, 2026. The value `claude_science` marks Claude Science sessions. Values that begin with `office_agents` mark Claude for Microsoft 365 sessions in Excel, PowerPoint, Word, and Outlook, so match those on the prefix.

**Tom:** Do the new products need another key?

**Priya:** They used the existing Compliance Access Key and the `read:compliance_user_data` scope. They were released in beta for Claude Enterprise organizations, on the same day that the session endpoints left beta for Cowork and Claude Code sessions.